**I passed a workspace ID when listing spend limits for our Claude Enterprise org and got a 400. What did I do wrong?**

The `workspace_id` filter isn't available to you. On the Claude API's beta List Spend Limits endpoint (`GET /v1/organizations/spend_limits`, which needs `anthropic-beta: spend-limit-reads-2026-09-26`), that optional query parameter works for Claude Console organizations only, and any other organization receives a 400 error. Remove it from your Enterprise request.

In a Claude Console organization, `workspace_id` takes a workspace ID of the form `wrkspc_...` and narrows the result to limits whose `scope.workspace_id` matches it. Listing a Console organization's limits is in an early access preview, with access requested from the Anthropic account team.